Tomás sells running gear and has a design template with an empty picture frame in it. The shoe photo is already on his online store, and he assumes the web address of the photo can simply be dropped into the frame.

That does not work, according to the social-content-engine skill in Anthropic's small-business plugin. In Canva, an autofill image field accepts only one kind of value: the asset ID returned when an image is uploaded. The skill therefore gives Claude three steps for getting a Shopify product image into Canva:

1. Upload the image from the Shopify image URL.
2. Poll the upload job, checking it repeatedly until it succeeds.
3. Record the returned asset ID.

The URL comes from Shopify's `images[].src` field. It is the starting point for the upload, while the recorded asset ID is what fills Tomás's frame.